**Planning exercise: a report-summarizing job on Claude Models on Google Cloud (Google managed)**

Suppose you want Claude to summarize a few hundred scanned reports each night, and your project uses Claude Models on Google Cloud (Google managed), the offering that Google operates as part of Agent Platform. Four constraints shape the design.

*How do the reports get in?* Two input sources are unsupported on this offering: the Files API, and URL sources for images and documents. A design that uploads reports through the Files API, or passes links to them, has to change.

*How much fits in one request?* Two limits apply. The context window is 1M tokens for Claude 4.6 and later models and for Claude Mythos Preview, and 200k tokens for the other Claude models. Claude Sonnet 4.6 therefore offers 1M tokens, while Claude Haiku 4.5 offers 200k. Separately, Agent Platform accepts request payloads of no more than 30 MB. Large documents or many images can hit 30 MB while the token count is still below the window, so measure bytes as well as tokens when you group reports into requests.

*How are the requests submitted?* The Message Batches API isn't available here, so the nightly job can't be built on it. The Messages API is supported. Four other endpoints are missing along with Message Batches: the Models API, Admin API, Compliance API, and Usage and Cost API.

*What provides fallback?* The `fallbacks` parameter, which requests server-side fallback, isn't supported on this offering. Build the job around the client-side fallback pattern instead.

The resulting plan sends Messages API requests under 30 MB, avoids Files API and URL inputs, and handles fallback on the client.